To the engineer behind a marathon-results recap writer, the identity token is just a long string with two dots in it. The Claude API sign-in rejects it, and he wants to see what the token actually says about the workload.

That string is the assertion in Workload Identity Federation (WIF): the JWT exchanged for a short-lived Anthropic token. With the JWT in the shell variable `JWT`, one `jq` command prints its payload:

```bash
jq -rR 'split(".")[1] | gsub("-";"+") | gsub("_";"/") | @base64d | fromjson' <<< "$JWT"
```

The output lists the claims. He compares `iss` with the registered `issuer_url`, `aud` with the federation rule's `audience`, `sub` with its `subject_prefix`, and the rest with its `claims` map. Decoding is the first manual check. The authentication history page in the Claude Console is the quicker starting point and often names the failed step.